One agent runs a documentation site for an open-source library: it edits pages, runs builds and reviews examples. Its prompt has swollen into pages of rules like "while reviewing, never edit".

Narrow specialists are a good fit for a multiagent session in Claude Managed Agents (beta). Every roster agent runs in its own thread with the model, system prompt and tools from its own config, so a reviewer can be given reading tools only. In the Python SDK:

```python
reviewer = client.beta.agents.create(
    name="Example reviewer",
    description="Read-only reviewer for code samples. Give it page paths; it reports errors.",
    model="claude-sonnet-5-6",
    system="Review only the pages you are pointed at.",
    tools=[{"type": "agent_toolset_20260401",
            "default_config": {"enabled": False, "permission_policy": {"type": "auto"}},
            "configs": [{"name": n, "enabled": True} for n in ("read", "glob", "grep")]}],
)
```

List `reviewer.id` on the coordinator's roster, the `predefined_agents` list under `subagents`. Each delegation costs a round-trip and a re-briefing, so small single-step jobs stay with the coordinator.